**How are searches and quantities handled when the commerce-agents shopping agent fills in a multi-step plan?**

Under the `planning-goals` skill in Anthropic's anthropics/commerce-agents repository, Claude gives each step of the plan its own search and sends all of those searches in one round. Quantities are sized from the framing facts, which are the goal, who it involves, where it happens, when it must be ready and the budget. Claude writes the number it sized for into the plan. A step that the customer already has covered is treated differently: it is marked as covered, gets no search, and carries nothing to buy.